**Q: Am I right that to test bash restrictions on a Claude Code slash command, you deliberately call something the command isn't allowed to run and expect it to be refused?**

That's correct, and it is the approach in the testing-strategies reference of the command-development skill (plugin-dev plugin). The sample command's `allowed-tools` frontmatter lists only `Bash(echo:*)`, yet its body tries an inline `ls -la /`:

```bash
cat > .claude/commands/test-forbidden.md << 'EOF'
---
description: Test forbidden command
allowed-tools: Bash(echo:*)
---

Trying forbidden: !`ls -la /`
EOF
```

When you invoke `/test-forbidden`, the call should fail or be blocked. The tester verifies that the result is a permission-denied message or another appropriate error.